**Q: I see an event saying a Claude Code session was updated. How can I find out what was actually touched?**

Read `updated_fields`. The `ccr_session_updated` activity in the Compliance API feed (GET `/v1/compliance/activities`) records that a Claude Code session's settings were updated, and this optional array of strings names the fields included in the update. Example names are "add_tags" and "remove_tags".

An update that included both of those fields would contain entries like these:

```json
{
  "type": "ccr_session_updated",
  "session_id": "cse_01HX...",
  "updated_fields": ["add_tags", "remove_tags"]
}
```

The sample is abridged and leaves out other fields such as `actor`. Because `updated_fields` is optional, don't assume that every event has it.